**When a developer's own cloud credentials sign Claude Code requests**

Claude Code in the terminal can run on the organization's connection while each developer's own Google Cloud or Azure credentials sign the model requests. That arrangement holds for an organization that manages Claude Code from the Enterprise Admin Console, has a connection with in-app Workforce Identity or in-app Entra ID sign-in on the `broker` flow (the OS identity broker for Microsoft Entra), and has left one switch off. The switch is **Allow Claude Code to sign in with the browser instead of the Entra broker**.